A `tool_result` that answers a programmatic tool call on the Claude API is read by the code Claude wrote, so it has to hold string data that Claude can deserialize. In this example the `content` is a JSON array encoded as a string:

```json
{
  "type": "tool_result",
  "tool_use_id": "toolu_01",
  "content": "[{\"customer_id\": \"C1\", \"revenue\": 45000}]"
}
```

The tool description should also document the output format clearly, for instance by explaining the `customer_id` and `revenue` fields. Check both points when a result is not parsed correctly.